Suppose an IT admin, or the user actually affected by a problem, needs to take part in an ongoing exchange with Claude support. They are not in it yet, because a chat opened in the support messenger has a single participant, whoever opened it. That person should go to the email thread for the conversation, reply there, and cc the colleague. Anything the cc'd colleague writes back becomes part of that same support conversation.